Earning a completion badge for Messages API tool use on Claude Academy depends on passing a single graded quiz. A learner should plan for roughly 1.5 hours of study spread over 9 lessons, eight of which are the main lessons that each address one problem with tool use. The course with this format is titled "Tool use with the Messages API", and it is meant for developers whose tool calls to Claude already work.